**`generate_prompt_with_cot`: layout of the prompt**

`generate_prompt_with_cot(schema, query)` is the Python function that builds the chain-of-thought prompt in the Claude Cookbook guide "Text to SQL with Claude" (published September 23, 2024). Chain-of-thought prompting asks Claude to break a problem into steps. The function returns five parts in a fixed order: a role line, the database schema, worked examples, the user's question and the output instructions. The `examples` variable holds the worked examples, defined earlier in the same function.

```python
return f"""You are an AI assistant that converts natural language queries into SQL.
Given the following SQL database schema:
<schema>
{schema}
</schema>
Here are some examples of natural language queries, thought processes, and their corresponding SQL:
<examples>
{examples}
</examples>
Now, convert the following natural language query into SQL:
<query>
{query}
</query>
Within <thought_process> tags, explain your thought process for creating the SQL query.
Then, within <sql> tags, provide your output SQL query.
"""
```